Once a minute, a script at an architecture-rendering studio's client portal fetches every customer record to see whether Anthropic's approval has moved. The developer would rather be told when to look.

The portal offers Enterprise Frontier Safeguards (EFS) through Claude Platform, where a webhook endpoint can subscribe to the `user_profile.program_status_updated` event. The event says that a customer's EFS status might have changed. Anthropic sends one, for example, when it approves a customer or withdraws approval, when a feature becomes `inactive`, or after the platform ends EFS for a customer.

The event carries no status, so the handler takes `data.user_profile_id`, calls `GET /v1/user_profiles/{id}`, and reads `programs.efs` on that user profile. A scheduled check still has a job: some changes send no event, such as a move to `pending` after the platform marks a customer, or a user profile's deletion.